`argocd.argoproj.io/hook-finalizer` is the finalizer to remove when, under Argo CD, an object stays after you clean up a failed setup Job for a compromised Claude Enterprise MCP tunnel. `kubectl edit` is one way to take it off. The cleanup itself applies to Helm installs where the failed Job or its pods remain once the Secrets are deleted, and it uses this command:

```bash
kubectl delete job,sa,role,rolebinding,netpol -n mcp-tunnel \
  --field-selector metadata.name=mcp-tunnel-setup
```